All five rates are required in every rate-override row of a Claude apps gateway's `gateway.yaml`, namely `input`, `output`, `cache_read`, `cache_write_5m`, and `cache_write_1h`. A row under `pricing.overrides` may still leave out either or both of the cache write keys if an older key stands in for what is missing. On a gateway running Claude Code earlier than v2.1.334, that older key is the one to write instead of the pair. Its name is `cache_write`.